The Link mobile app and app.link.com are the two places where a user approves the amount of a purchase paid with Link, Stripe's digital wallet, under a beta feature announced on October 21, 2026. That approval step follows a request such as asking for office printer ink. The product that takes the request, locates the item and asks for approval is Claude Duet.